The comps-analysis skill in the market-researcher plugin of Anthropic's financial-services repository adjusts comparable company analyses by industry. For Software/SaaS peers, it says to add ARR (annual recurring revenue), Net Dollar Retention and CAC (customer acquisition cost) Payback Period, and to emphasize Rule of 40, FCF (free cash flow) margins and gross margins above 70%. For healthcare peers, it says to add R&D/Revenue, pipeline value and regulatory status, and to emphasize EBITDA margins, growth rates and reimbursement risk.